**Q: I'd love to give Claude some capabilities without hosting or executing anything on my side. Does the Claude API have tools that just run for me?**

Yes, those are server tools, which run on Anthropic's infrastructure. They include `web_search`, `web_fetch`, `code_execution` and `tool_search`. Anthropic performs the call, and you see the results directly without writing execution code. With web search, for example, the cited results come back in the same response.

Keep one condition in mind: this direct behavior doesn't hold when Claude calls a server tool in the same group of parallel tool calls as one of your client tools (tools that your application runs). Also note that `bash` and `text_editor` aren't in the server group. Their schemas come from Anthropic, but your application executes them.